**Why would a security scan rewrite my skill's text instead of just reading it?**

The reason is a gap between what a model perceives and what software executes. In Claude Desktop on third-party (3P) with skill scanning on, a model reviews the text files of a skill or plugin, and that model doesn't see some characters. A program that runs the same file acts on every character in it. Claude Desktop therefore removes or replaces such characters before it sends the text to the scanning model, and when the result is **Pass** or **Caution**, it saves that same cleaned text. Most invisible and control characters are removed, for example, and curly quotes and no-break spaces are replaced. What gets stored is the text that the model was given.